Priya set up her company's Claude Desktop deployment months ago for analysts, and she now wants the engineers' terminals under the same central control. She assumed that the engineers would start from a blank slate.

They won't. The Enterprise Admin Console can administer Claude Code in the terminal and in VS Code (version 2.1.336 or later) once developers sign in to the organization. Claude Code follows some of the fields on the **Desktop 3P** pages, so values that Priya saved for Claude Desktop apply in the terminal too.

Before she turns on sign-in from Claude Code, she opens **Organization settings > Desktop 3P** and checks that each value also works for developers. Some fields change what developers can do, such as **Model list** and **Allowed egress hosts**. Others change what she collects from them, such as **OTLP endpoint**.